An engineer tuning a natural-language database query helper on the Claude API plans to test each speed fix by switching it off, but has left two things off the list. Caching seems too obviously useful to question, and the new model and lower effort level have no off switch. In a measured latency search, which compares many speed changes on an eval, both belong in the removal check. Caching is removed once like any other kept change. A sweep setting that the winning setup changed (model, effort, thinking or fast mode) also counts as a kept change, and removing it means setting it back to the value in the baseline, the setup currently in use. To get the effort change's share, the engineer restores the baseline's effort, leaves everything else in place, and records how seconds, quality and cost per task move.